Version pinning for `@zoom/appssdk` means choosing how strictly package.json fixes the Zoom Apps SDK version. The migration guide in the Zoom plugin's zoom-apps-sdk skill (anthropics/knowledge-work-plugins) describes three strategies, each with a risk level and a typical use.

| Strategy | package.json | Risk | Use when |
|---|---|---|---|
| Exact | `"0.16.26"` | Lowest | Production apps, critical stability |
| Patch | `"~0.16.26"` | Low | Most apps |
| Minor | `"^0.16.26"` | Medium | Active development |